**Seeing when an organization restricted new organization creation**

An organization can prevent people with email addresses at its verified domains from creating new organizations. When it begins doing so, the Compliance API activity feed (`GET /v1/compliance/activities`) describes the change with the value "blocked", and when it lifts the restriction the value is "unblocked". Both values appear in the same place: the `reason` field of an `org_creation_blocked` activity. Because `reason` is optional and can be null, code that reads the feed should allow for records with no value there.

```json
{ "type": "org_creation_blocked", "reason": "unblocked" }
```